# Briefing: The Zoom Plugin's Contact Center Android Troubleshooting Guide

The Zoom plugin is a partner-built Claude plugin for planning, building and debugging Zoom integrations, kept in the anthropics/knowledge-work-plugins GitHub repository. Its contact-center skill contains a guide titled "Android Common Issues", at `partner-built/zoom-plugin/skills/contact-center/android/troubleshooting/common-issues.md`. The guide takes five common problems with the Zoom Contact Center Android SDK and gives a cause and a fix for each one.

The five problems are these: the SDK works inconsistently across screens, the app hits `NoClassDefFoundError` or viewBinding errors, the video or chat UI does not open, events do not fire, and a rejoin link opens the browser but not the app.

The first two entries concern how the SDK is set up in the app.

**Inconsistent behavior across screens.** The guide traces this symptom to one cause, which is that the SDK was initialized too late. Its fix names the place where initialization belongs: `Application.onCreate`.

**`NoClassDefFoundError` and viewBinding errors.** These two errors share one entry. The guide attributes them to expected dependencies that are missing or to view binding configuration that is missing. Its fix has two parts. The developer matches the module requirements of the SDK package, and also ensures that the build configuration aligns with the current SDK release notes.

The two setup entries therefore send a developer to different places. Uneven behavior between screens is corrected in the app's initialization code, while the class and binding errors are corrected in the dependencies and the build configuration.